Before his team has any live agent traffic on Amazon Bedrock, a QA engineer named Kwame needs a fake response for testing a status page. He has been guessing at field names, and he would rather model the fixture on a realistic reply for one line of agent work.

The example 200 response of Get Session Thread (Amazon Bedrock) gives him the shape. This endpoint of the Claude API's beta Managed Agents interface retrieves one execution thread of a session through `GET /anthropic/v1/sessions/{session_id}/threads/{thread_id}`. The example has eleven top-level fields: `id`, `agent`, `archived_at`, `created_at`, `parent_thread_id`, `session_id`, `stats`, `status`, `type`, `updated_at` and `usage`. In it, `type` is `"session_thread"` and `status` is `"idle"`. Both `archived_at` and `parent_thread_id` are `null`, while `created_at` and `updated_at` are `"2026-03-15T10:00:00Z"`. Kwame builds his fixture with those eleven keys and gives `agent`, `stats` and `usage` nested objects.